Tying a Zoom participant's video to a React component's lifecycle means attaching in an effect and detaching in its cleanup. After `stream.attachVideo(userId, quality)` resolves, a `mounted` flag is checked before the container ref is emptied and the new element appended. On cleanup the flag turns false, and `stream.detachVideo(userId)` runs only if attachment happened. The Zoom plugin for Claude's video-rendering guide for the Zoom Video SDK for Web packages this pattern as `VideoTile`, which accepts `userId`, `stream` and `quality` (optional, `VideoQuality.Video_360P` by default).

```typescript
return () => {
  mounted = false;
  if (isAttached) {
    stream.detachVideo(userId).catch(console.error);
  }
};
```